**Q: I'm new to the ai-governance-legal plugin. When I describe an AI idea to the use-case-triage skill, what does it compare my idea against?**

It compares it against your own use case registry. The use-case-triage skill, part of the ai-governance-legal plugin in Anthropic's claude-for-legal repository, classifies proposed AI use cases as approved, conditional or not approved. Step 2 of its process is the registry lookup, where Claude is told to open this practice profile file:

```
~/.claude/plugins/config/claude-for-legal/ai-governance-legal/CLAUDE.md
```

Claude checks the use case registry in that file for a direct or close match to what you proposed. If an entry directly matches, the instruction is simple: apply that entry as it stands. Near matches and use cases with no match at all are handled by separate rules.